**Q: I'm trying to hook up Slack's MCP server to Claude Code, but it doesn't do Dynamic Client Registration. Is OAuth a dead end here?**

A: No. Claude Code 2.1.30, released on February 3, 2026, added pre-configured OAuth client credentials for exactly this case: MCP (Model Context Protocol) servers that don't support Dynamic Client Registration. Slack was the example the release named. You supply the credentials yourself when you add the server with the `claude mcp add` command, using two flags: `--client-id` for the OAuth client ID and `--client-secret` for the client secret. Run `claude --version` first to confirm that you have 2.1.30 or later.